SEP-2575, the Model Context Protocol (MCP) proposal created on 2025-06-18, spells out what statefulness costs client developers. They have to write complex code to manage a persistent connection. That code must also handle network failures, which the proposal treats as inevitable, and the reconnections that follow, including logic to resynchronize state after a disconnect. The proposal counts this as the client-side part of MCP's implementation complexity.